An engineer who has just joined a product-catalog enrichment startup finds a note saying the company "accepted Anthropic's data terms". He takes that as clearance to start storing retailers' Claude safety data in the startup's own bucket.

It depends on which terms were accepted. Keeping customers' safety data in a bucket that the company or the customer holds is Enterprise Frontier Safeguards (EFS), and EFS has terms of its own. A company that accepted only the zero data retention (ZDR) terms, and not the EFS terms, isn't on the EFS path for its customers; it follows the User profiles guide instead. His first step is to check which terms the note refers to. If the startup does want to offer EFS, which is in beta, it also needs Anthropic's approval.